"One NCR, one row" is the rule that prevents duplicates when a nonconformance report (NCR) gets written up a second time. The later run replaces the existing Quality Register row by its key while preserving the 8D fields that the `root-cause-capa` skill put there. Because that register covers only NCRs run through the plugin, a request to close an NCR with no row results in nothing being closed and a reply that the NCR is not in the register. Both behaviors are specified by `ncr-writeup` in Claude for Manufacturing.